Claude Code sessions are often run several at a time by quantitative researchers, according to Anthropic's guide "The AI Investment Firm". The guide makes the point while describing how researchers explore and backtest signals in their firm's data and tools. Their requests vary in depth: they ask Claude Code for quick answers, and they also ask it for long, careful analysis.